The monitoring chart for a bicycle-repair advice app shows one number, "reasoning lost", and it refuses to reach zero even after the team stopped trimming old messages. The app runs on Claude Opus 5.5 and sometimes moves a conversation to another model.

That single number mixes two things. With preserved thinking, each `thinking` block's `signature` records both the conversation that produced it and the model that produced it, and two separate checks report into the same Claude API response. The prefix check emits `prefix_binding_mismatch` when earlier content (the `system` prompt, `tools` or prior messages) was edited. The model check emits `model_binding_mismatch` when the current model cannot read a block.

Only `prefix_binding_mismatch` measures edits made by the app's own code. The team should split the chart into two counts, use the prefix count to judge its fixes, and state the model count beside it.